CODE_OF_CONDUCT.md in anthropics/claude-for-financial-advisors, the GitHub repository for Anthropic's Claude for Financial Advisors plugin, sets out five expected behaviors for participants. They should use welcoming and inclusive language and respect differing viewpoints and experiences. They should also accept constructive criticism gracefully, focus on what is best for the community and the project, and show empathy toward other community members.